**Sparing customers a custom Okta app**

Customers who want Claude to auto-connect their users to a connector may end up creating a custom Okta app for the product, even though the product already has an app in the Okta Integration Network. The developer can prevent that extra work by collaborating with Okta on the existing app. The capability to have switched on is Cross App Access (XAA). This advice concerns products supporting Enterprise Managed Auth for Claude connectors, which Team and Enterprise plans offer.